# Worked Example: Adding Formulas to the Simple Comps Template

The comps-analysis skill (repository anthropics/financial-services) supplies a "Simple Version" template for a comparable company analysis. Its title block lists Microsoft, Alphabet and Amazon, "As of Q4 2024", in USD millions, and the cells hold sample figures. The Operating Metrics block has columns for last-twelve-months (LTM) revenue, YoY growth, gross margin, LTM EBITDA and EBITDA margin. The Valuation Multiples block has market cap, enterprise value (EV), EV/Revenue, EV/EBITDA and P/E.

**Company rows.** A margin is a simple ratio of two cells. The skill's formula reference gives that pattern and two guarded variants:

```excel
=B7/C7                   // Simple ratio (Margin)
=IF(B7>0, C7/B7, "N/A")  // Conditional calculation
=IFERROR(C7/D7, 0)       // Handle divide by zero
```

The `IF` version divides only when B7 is positive and otherwise shows "N/A". The `IFERROR` version returns 0 when the division fails.

**The gap.** One blank row follows the last company. The skill's optional formatting checklist says not to add a "SECTOR STATISTICS" or "VALUATION STATISTICS" header row.

**Statistics rows.** Each block ends with Median, 75th percentile and 25th percentile rows:

```excel
=MEDIAN(range)           // Middle value
=QUARTILE(range, 3)      // 75th percentile
=QUARTILE(range, 1)      // 25th percentile
```

The template's sample EV/Revenue multiples are 13.5x, 5.6x and 3.6x, so `MEDIAN` over that column would return 5.6x.

**Further statistics.** The same reference also lists `=AVERAGE(range)` for the simple mean, `=MAX(range)` and `=MIN(range)` for the extremes, and `=STDEV.P(range)` for standard deviation.